**I'm setting up ZDR for our customers on Amazon Bedrock, and the retention check can't find one of our Claude models at all. I assume that means the model is unsupported?**

A missing result doesn't settle it. The request that reports a model's effective retention mode and its `allowed_modes` exists only on the `bedrock-mantle` endpoint. When it doesn't find a model, Amazon Bedrock might offer that model only on the other endpoint, `bedrock-runtime`.

You find out whether such a model works with zero data retention (ZDR) later in the setup. Set the account's retention mode to `none` first, and then send the model a test request. This case differs from a model that the check does find but whose `allowed_modes` lacks `none`. For that model, don't change the mode, and contact your Anthropic account team.